Many turns have no cache miss reason to print: the first turn has nothing to compare, matching requests show no divergence, and a very fast response may leave the comparison unfinished. Python code using the Anthropic SDK therefore checks the outer field and then the inner one on a response from `client.beta.messages.create`:

```python
diagnostics = response.diagnostics
if diagnostics is not None and diagnostics.cache_miss_reason is not None:
    print(diagnostics.cache_miss_reason.type)
```

Only after both checks pass does Claude API cache diagnostics have a `cache_miss_reason.type` to read.